Numbered markers such as 01 / 02 / 03 belong in a design only when the content really forms a sequence, as a timeline or a stepped process does. This is one case of a wider principle: borders, outlines, dividers, numbering, labels and eyebrows, the labels set above headings, should tell the viewer something useful about the content instead of serving as decoration. The principle that visual structure is information is stated in the frontend-design skill, found in the GitHub repository anthropics/claude-plugins-official.